An interface that reserves a reasoning panel for every Claude reply will sometimes have nothing to put in it. Within a single Claude API conversation, turns with thinking can sit next to turns without it, because Claude decides per request whether to reason first. That behavior is adaptive thinking. With Claude Fable 5.2 at an effort of `high` or above, the panel would have a thinking turn behind it nearly every time, though "almost every reply" still leaves exceptions.